Sam is about to edit the system prompt of a stationery shop's agent and wants to know what else must change in the same pull request. Step 4 of the commerce-builder plugin's `/author-commerce-evals` command answers this: after every prompt, skill or runtime change, re-record the cases and refresh the baseline in the same change. Cases run live with recording on, and each failure is reported with its scorer and a call on whether the agent or the case is wrong. CI then replays the recordings against a baseline file of known failures kept beside them, so a new failure fails the build. Live runs are scheduled according to the run pattern in the commerce-evals skill.